Consistency and Accessibility are the fourth and fifth dimensions in the framework of the design-critique skill, part of Anthropic's Design plugin in anthropics/knowledge-work-plugins. The Consistency check asks whether the work follows the design system, whether spacing, colors and typography are consistent, and whether similar elements behave similarly. The Accessibility check lists four items: color contrast ratios, touch target sizes, text readability and alternative text for images.